Engineers at Sunita's manufacturing company have a search index running on the office network, and she wants Claude's lookups answered from it rather than by an outside search vendor. She also assumes that the words searched for would then stay entirely on that network.

The first part is achievable in Claude Desktop on third-party (3P). Search queries go to whichever backend is configured. To keep the backend itself inside the network, Sunita adds the built-in `websearch` server to `managedMcpServers` with `provider: "custom"` and points `customUrl` at the index running inside the company's boundary. A self-hosted MCP server pointed at that index works too.

Her assumption is wrong, though. In every web search option (provider-native, built-in, gateway-side or remote search MCP), the query is also visible to the inference provider as part of the conversation, because the model emits the search call.